An IT lead at a logistics firm manages the company's encryption keys for Claude and has just learned that the design team built a year of mockups on claude.ai/design. She wants to know whether that work sits under the company's key, and how to get it there.

Standalone Claude Design doesn't support customer-managed encryption keys (CMEK), so its data might not be encrypted under the organization's key. Moving the work to Claude changes that. Organizations with CMEK can move individual projects, lists of projects, design systems, or everything at once. A moved project becomes an artifact, and from then on CMEK applies to it the same way it applies to artifacts created in Claude. The standalone site closes on December 14, 2026, so the move has to happen before then.